A TypeScript developer building an assistant that enters invoices into a desktop accounting package has started a long switch statement. It inspects each action Claude asks for, pulls out its parameters, and assembles a reply block by hand.

The Claude SDKs already offer a class for this plumbing. For computer use, the client-side tool that lets Claude work a desktop with screenshots, mouse and keyboard, the recommended starting point in Python and TypeScript is the SDK's computer toolset class. The class parses each action Claude requests and builds its result, which is the work the switch statement was doing.

The SDK class is in beta, although the underlying request shape, the `computer_toolset_20260801` tools entry, is GA and needs no beta header. The application still supplies the sandboxed desktop where the actions run. The class is described at `https://platform.claude.com/docs/en/agents-and-tools/tool-use/browser-use-sdk.md`.